**I deleted `ANTHROPIC_API_KEY` from my repo secrets while uninstalling the Claude Code GitHub Action, so that key is dead now, correct?**

The key still works. Removing a GitHub secret deletes only the stored copy, and the credential it contained remains valid. To retire the API key completely, delete it in the Claude Console at platform.claude.com as well. Check one more place while you clean up the Claude Code GitHub Action: if the secret was shared across repositories, delete it from the organization-level Actions secrets in addition to the repository. The same removal steps apply if you authenticated with `CLAUDE_CODE_OAUTH_TOKEN`, and deleting that secret leaves its token valid too.